A Safety Case in Enterprise Frontier Safeguards (beta) covers a set of messages, and reviewers may want to judge some of them individually. The response file allows one entry per judged message, giving its `item_id` and `determination`, plus a `policy_category` if wanted when the result is `violation`. Messages can be skipped. A repeated `item_id`, or one from outside the Safety Case, makes the file invalid. These entries go in `verdicts`, which can be omitted but can't be set to `null`.